The AI-native SDLC playbook from Anthropic tiers the agent's deployment autonomy by environment in its CI/CD play. In development, the agent deploys freely. In production, the agent prepares the release, the release manager authorizes it, and a hook, meaning a script that runs before Claude acts and can allow, ask or block, enforces the production gate. Staging, according to the playbook, "sits somewhere in the middle."